**How do I get page two of the RBAC group list in the Claude Code Managed Settings API? I tried `page=2`.**

The `page` parameter takes a token, not a page number. Each response from `GET /v1/organizations/claude_code/managed_settings/rbac_groups` has a `next_page` field, which is either a string or null. Copy that string into the optional `page` query parameter of your following request:

```bash
curl "https://api.anthropic.com/v1/organizations/claude_code/managed_settings/rbac_groups?page=$NEXT_PAGE" \
    -H 'anthropic-version: 2026-10-21' \
    -H 'anthropic-beta: ce-claude-code-managed-settings-2026-10-06' \
    -H "Authorization: Bearer $ANTHROPIC_API_KEY"
```

Here `$NEXT_PAGE` holds the previous `next_page` value. If the groups' precedence order changes between pages, you get a `409` and must list again from the first page. The API is in beta and restricted to Claude Enterprise organizations.